A photo marketplace uses Claude to write captions that shoppers see. Shoppers never type to the model, so the developer expects the product to be treated like an internal tool. His organization has Legacy zero data retention (Legacy ZDR), and he wants to use Covered Models, which require data retention, under it.

The data retention exemption from the Enterprise Frontier Safeguards (EFS, in beta) application on Claude Platform doesn't cover this product. Products for people outside the company count as **Customer use**, whether or not they are a promptable offering, meaning one where outside people prompt the model and get open-ended responses.

Timing matters. The product's organization gets the **Customer use** setting during Finish setup, after approval, and he can't undo it himself. He should choose his route before then: accept separate terms, or, having no promptable offering, ask for the same access without them.